Green checkmarks fill the provisioning log of a building-code assistant, which offers Claude to architecture firms through Amazon Bedrock. A week later the developer learns that deliveries to one firm's bucket have been failing, and he had treated AWS's acceptance of the bucket as proof it was fine.

Acceptance proves less than that. With Enterprise Frontier Safeguards (EFS), retained prompts and responses go to an S3 bucket held by the platform or the end customer. AWS accepts a bucket with either of two settings, yet deliveries to it fail:

* An Object Lock default retention
* A bucket policy that denies uploads without an encryption header

He checks the firm's bucket for both. Neither should be set on an EFS bucket, and that holds whether his company or the architecture firm is the party that created it.